The number of unreconciled bank lines is the "needs attention" signal for a Xero month-end close, yet Xero's Account Transactions report, which stands in as the register when no Xero connector entry works, leaves those lines out. Two options are given to Claude. It can request the count from the owner, who finds it on the bank reconciliation screen, as a third item alongside that report and the Profit and Loss export. Otherwise the packet should state that the count was unavailable. Both options come from month-end-prep, a skill in Anthropic's Small Business plugin.